Before approving a shared tool, QA lead Dmitri asks what a teammate would type and what would come back. The standard plugin example in the plugin-structure skill of Anthropic's plugin-dev plugin illustrates this for its `code-quality` plugin. The commands are invoked as slash commands inside a `claude` session:

```
$ claude
> /lint
Running linter checks...

Critical Issues (2):
  src/api/users.js:45 - SQL injection vulnerability
  src/utils/helpers.js:12 - Unhandled promise rejection
```

The sample `/lint` output groups findings into Critical Issues, Warnings and Style Suggestions, each with a file and line number. The sample `/test` output reports counts (245 passed, 3 failed, 2 skipped), a coverage figure of 87.3%, untested files such as `src/utils/cache.js` at 0% coverage, and details of failed tests, such as "Expected 200, received 500". These figures are illustrative sample output.